An adviser to a minister has health figures from one department and school figures from another, and she has been asked where the two problems coincide.

Anthropic presents a government use case in which Claude joins datasets across departments, shows where health and education outcomes overlap, and drafts briefs with interventions the departments can run together.

Its example attaches two files, District_Health_Facilities_Q2_2026 (XLSX) and School_Enrollment_2026 (CSV). The example prompt asks Claude to identify the ten districts where cervical cancer screening rates and secondary school attendance for girls are both below the national median. It then asks for a brief for the Minister covering the overlap, likely causes, and three joint interventions that the two ministries could run together.